**My buckets are saved. Can I enroll the project yet?**

Not until Anthropic has finished checking them. A company setting up Enterprise Frontier Safeguards (EFS, beta) for Claude on Google Cloud follows a fixed sequence: storage becomes ready, two Google settings get checked, and enrollment comes last. Storage counts as ready when the retrieved data controls list each bucket, and each key if there is one, as `active`. The two settings are Google's data retention and data sharing, and a platform with new projects can skip that check because both start off. Checking the settings and enrolling together make up the stage named "Turn on EFS".